**Capping how many deployments Terraform fetches**

By default, a Terraform listing of Claude Managed Agents deployments through the Anthropic provider fetches every item. To put a ceiling on the count, give the `anthropic_beta_deployments` data source a number in `max_items`. A value of 0 does not mean "fetch nothing": it behaves the same as omitting the argument, and all items come back.

```hcl
# Fetches all items, same as leaving max_items unset
data "anthropic_beta_deployments" "everything" {
  max_items = 0
}
```